`list_packages` and `run_tests` show the two ways that an async tool loop on the Claude Messages API treats a tool call. `list_packages` is quick, so the loop answers it right away. `run_tests` is slow, described to Claude as a run that takes minutes, so the loop executes it in the background. In Anthropic's tutorial both tools are stand-ins: the slow one sleeps for 10 seconds and then returns a fixed summary.